A developer at a publishing house is designing an internal dashboard of Claude capacity. His first sketch has one row per model name, and he has no place to put bulk jobs or web lookups.

The Claude API organizes these numbers differently, and the dashboard is easier to build if it follows suit. `GET /v1/organizations/rate_limits` returns one entry per rate-limit group. A group is either a model family or an API-surface category, such as the Message Batches API or the web search tool. Each entry contains the set of limiter values that apply to its group.

So he should draw one row per entry in the `data` array. The entry's `group` object labels the row, and its `limits` array fills the columns. Model families and API surfaces then sit side by side in the same table.